A choir director commissioned a tool that uses Claude to draft concert program notes, and she wants to read how it did on each test piece. The developer's first thought is to email her the raw line-by-line JSON.

`/claude-api build-eval` has a better output for this. The file meant for reading per-case results is `.claude/hillclimb/<flow>/report.html`, while `results.jsonl` is an implementation detail. No alternative version of the tool is needed for the report to be useful. When the baseline is the only variant on disk, it renders as a pure eval viewer with a per-case table and click-through transcripts. If it was produced by the lite builder, `build-report-lite.mjs`, those transcripts are links to trace files.

The developer sends the path to `report.html` with a one-line headline stating the baseline score and the number of cases.